**"Enter model name" when the gateway does list Claude models**

The "Enter model name" screen in the Claude for M365 Office add-ins can appear even when an LLM gateway with `gateway_api_format: anthropic` includes Claude models in its `GET /v1/models` response. Typing a model ID yourself usually doesn't help in this case, because the add-in replaces an ID that isn't on the gateway's list. The fix belongs to the IT team, which needs to correct the list or allow the user's token to call the models that it contains.